**Choosing which Remote Control alerts reach your phone**

Phone alerts from a Claude Code Remote Control session come in two kinds, each with its own switch, and nothing stops you from turning on both. One kind tells you that a permission prompt or a question is waiting for an answer. The other kind is proactive. Open `/config` in the terminal to find the switches: permission prompts and questions fall under **Push when actions required**, and proactive notifications fall under **Push when Claude decides**.